An indie developer making a songwriting companion plans to adopt a Claude API feature that has to hold some data on Anthropic's side to function. A bandmate testing the app asks whether unfinished lyrics will linger there or end up teaching a future model.

For features that require storage, Anthropic makes three commitments. It retains only what is technically necessary for the feature to work. It purges retained data on the shortest practical time to live (TTL), meaning the period after which data is deleted, and it aims to give customers control over how long data is retained. It never uses retained data for model training without the customer's express permission.

The specifics vary by feature. The developer opens that feature's documentation page, which states what is held and, where a specific TTL applies, the retention duration.